The sequence user, system, assistant is accepted by the Claude Messages API, and so is user, system with nothing afterward. The sequence user, system, user is rejected with a 400 error, as is a system entry that follows an ordinary text reply from the assistant. An `assistant` turn qualifies as the preceding entry only when it ends in a server tool result. These outcomes come from the placement rule for mid-conversation system messages, the `role: "system"` entries in `messages`, whenever they hold `text`, `tool_addition`, or `tool_removal` content. The feature works on supported models, including Claude Opus 5.6, and tool changes are in beta.